**RingCentral Chat: a Claude plugin for RingCentral Team Chat**

RingCentral Chat is a plugin in the Claude marketplace. Once added, it connects Claude to RingCentral Team Chat, and its stated purpose is to let a person stay on top of team communications and collaborate there from inside Claude. The listing names three areas of daily work that the connection is meant to streamline: workplace communication, team management and workspace organization. In each case the work happens without switching tabs between Claude and the chat application.

The intended users are both individuals and teams. According to the listing, the plugin is designed for people who want to use AI to automate administrative chat tasks, to catch up on discussions that move quickly, and to collaborate efficiently inside RingCentral Team Chat.

Messaging is the first feature that the listing describes. From Claude, a user can draft a message, send it, or reply to an existing one. These actions apply in two kinds of places: teams, and direct conversations.

One condition applies to the whole integration. RingCentral Chat is in Beta while its features are actively refined and user feedback is gathered. The listing adds a note that, because this is a Beta connector, its functionality and server features may evolve based on feedback from the community and from users.